A retailer's engineering team reaches Claude through AWS and works with AWS credentials. One engineer found a command for relabelling an encryption key record, but it targets `api.anthropic.com` with an Anthropic API key, which is not how her environment is set up.

On Claude Platform on AWS, the beta Update External Key endpoint is called at a regional host with a request signed using AWS SigV4. It partially updates an external key config, the organization's CMEK record:

```bash
curl https://aws-external-anthropic.$AWS_REGION.api.aws/v1/organizations/external_keys/$EXTERNAL_KEY_ID \
    -H 'Content-Type: application/json' \
    -H 'anthropic-version: 2026-10-21' \
    --aws-sigv4 "aws:amz:$AWS_REGION:aws-external-anthropic" \
    --user "$AWS_ACCESS_KEY_ID:$AWS_SECRET_ACCESS_KEY" \
    -H "x-amz-security-token: $AWS_SESSION_TOKEN" \
    -H "anthropic-workspace-id: $ANTHROPIC_AWS_WORKSPACE_ID" \
    -d '{}'
```

The call carries the session token and an `anthropic-workspace-id` header. She puts the new `display_name` in the JSON body in place of `{}`, and the fields she omits are left unchanged.